**I'm estimating costs for a TypeScript app that uploads reports to the Claude Files API, lists them often and deletes old ones. Am I charged per file operation?**

File operations such as upload, list and delete are free, so calls to `client.files.upload`, `client.files.list()` and `client.files.delete` in the Anthropic TypeScript SDK add nothing to the estimate. The charge arises when a file's content is used in a message. If a Messages API request references an uploaded report through `file_id` in a content block, that content is billed as input tokens. Base your estimate on the file content your messages use, and leave the number of upload, list and delete calls out of it. The `client.files` methods need SDK 0.119.0 or later and no beta header.